**Someone changed our cookie import setting for Claude's desktop browser. I searched the audit log export and found no event for it. Where is it recorded?**

Look in the Compliance API, if your organization has it turned on. Changes to **Import cookies from other browsers**, the setting that allows or blocks cookie import for Claude's built-in browser on Team and Enterprise plans, are recorded there under this name:

```
built_in_browser_data_import_enabled
```

Your search came up empty because these changes aren't listed as their own event in the audit log export. The Compliance API record applies only when the Compliance API is turned on for the organization.